**How Claude Code resolves name collisions across directory levels**

Two skills with the same name both remain usable in Claude Code 2.1.178, because the nested one is shown as `<dir>:<name>`; such skills load during work on files where the nested `.claude/skills` directory lives. Agents, workflows and output styles follow a different rule, in which proximity to the working directory decides the collision. A workflow saved at project scope goes to whichever existing `.claude/workflows/` is closest. These rules make up the release's support for nested `.claude/` directories.